**Serve the new certificate** is the step after rerunning setup when you replace a setup-created certificate authority (CA) on a Claude Enterprise MCP tunnel. It begins by checking that the stored CA signed the stored server certificate. On Docker Compose, from the deployment directory:

```bash
sudo openssl verify -no-CApath -no-CAstore -CAfile data/ca.crt data/tls.crt
```

Proceed only when the check prints `OK`. On any other result, revoke nothing.